**Q: Which switch in the Agent SDK Workshop demo lets the agent fetch information, and what's it using underneath?**

The switch is `ENABLE_TOOLS`, and turning it on in `config.py` takes the guided demo to stage 1. Underneath, it relies on two primitives of the Claude Agent SDK for Python: `@tool` and `mcp_servers`. With them the agent can look things up, whereas at stage 0 it has only a `system_prompt` and can only chat. After flipping the switch, run `./workshop demo` again and compare the result on the same task. The lookups are answered from local mock data, as with every tool in the workshop, so no outside service or extra credential is involved.